Elena's team runs a Model Context Protocol (MCP) server for their ticketing system. They pass around written procedures for triaging tickets as loose files, and she would like connected clients to find those instructions, plus their companion files, from the server itself.

Skills over MCP is the extension for that. Kept in the `modelcontextprotocol/ext-skills` repository, it lets clients discover and read Agent Skills from MCP servers: they discover workflow instructions and read supporting files through MCP resources. The extension is at the Beta stage, so real usage is welcome, while changes remain possible and breaking ones are documented. Its destination, either Stable or Core, is not yet stated. Elena should check the MCP client matrix for implementation support in the clients her team uses.